`cma-server` and `cma` are the two namespaces in a Kubernetes install of self-hosted Claude Managed Agents, the first for the servers and the second for the dispatcher and sandbox pods. You create each with `kubectl create namespace` and then give both an identical pair of pod security labels:

```bash
kubectl create namespace cma-server
kubectl label namespace cma-server pod-security.kubernetes.io/enforce=restricted pod-security.kubernetes.io/enforce-version=latest
kubectl create namespace cma
kubectl label namespace cma pod-security.kubernetes.io/enforce=restricted pod-security.kubernetes.io/enforce-version=latest
```